`@anthropic-ai/vertex-sdk` and `Anthropic.Vertex` are the dedicated Vertex packages that give TypeScript and C# projects access to Claude Models on Google Cloud (Google managed). The npm package provides `AnthropicVertex` to TypeScript code:

```bash
npm install @anthropic-ai/vertex-sdk
```

The .NET package provides C# code with a client whose name is slightly longer, `AnthropicVertexClient`:

```bash
dotnet add package Anthropic.Vertex
```